**Account & usage and "Open folder" in VS Code**

Account & usage in Claude Code for VS Code began showing the spend limit of a Claude apps gateway in version 2.1.359, released January 5, 2027. That release also added an "Open folder" button in VS Code. The button is for a Remote Control session that ran in another folder on the same computer.